**Q: In a Claude Code plugin agent's frontmatter, `tools` is the only optional field, yes?**

Yes, going by the frontmatter summary in the plugin-dev agent-development skill. Frontmatter is the YAML block at the top of the agent's Markdown file, and the skill lists five fields for it. Four are required: `name` in lowercase with hyphens, `description` with prose triggers, `model` set to `inherit`, `sonnet`, `opus` or `haiku`, and `color` set to a color name. The `tools` field is optional and takes an array of tool names such as `["Read", "Grep"]`. If it is omitted, the agent has access to all tools. The skill's minimal agent leaves it out:

```markdown
---
name: simple-agent
description: Use this agent when [condition]. Typical triggers include [trigger 1] and [trigger 2]. See "When to invoke" in the agent body.
model: inherit
color: blue
---
```